**Q: We skipped express admin setup for now. Does that block us from running an auto-connect test with Claude?**

It doesn't. Express admin setup is recommended for Enterprise Managed Auth but optional. Without it, you register the issuer URL by hand in your test workspace, the tenant in your own product whose trusted issuers your authorization server checks.

For **Claude-issued** assertions, copy the **Issuer URL** that Claude's auto-connect setup displays and register it in that workspace. If your product uses a tenant ID, enter the workspace's ID in the **Tenant ID** field of the setup. After that, click **Test connection** under **Connection status**. Run the test as an Owner or Primary Owner of a Claude organization on a Team or Enterprise plan.